**Scopes that let a Compliance Access Key read a flagged message**

A Compliance Access Key of a parent organization, or of an organization under one, can fetch a message Anthropic flagged for review using either `read:compliance_user_data` or `read:org_audit`. Those two scopes are substitutes, available to such keys, for the scope that Get Review Item (`GET /v1/compliance/review/items/{item_id}`, a beta endpoint in the Claude API's Compliance API) otherwise asks of a Compliance Access Key. That standard scope is `read:compliance_review_items`.